The command `/claude-api cost-optimize` performs a holistic cost pass over the way a project uses the Claude API.

```
/claude-api cost-optimize
```

Its coverage spans request shape, caching, loop structure, output, batching, effort and model. The pass opens by establishing three things, namely the scope, the quality bar and the baseline. It closes with two deliverables, which are the cost profile and the changes.